An accounting firm's invoice-parsing daemon lives on a virtual machine with no containers. Its developer has seen Kubernetes setups where a companion container keeps the identity token fresh, and needs an equivalent for calling the Claude API from this host.

Workload Identity Federation with SPIRE covers virtual machines and bare-metal hosts, wherever SPIRE Agent runs. The same utility is used, spiffe-helper, which connects to the agent socket, fetches a JWT-SVID (the workload's signed identity token), writes it to a file, and refetches it before expiry.

On a VM or bare metal, spiffe-helper runs as a system service alongside the workload, and both are pointed at a shared directory. The helper's `cert_dir` setting names that directory and `jwt_svid_file_name` names the file. With `cert_dir = "/var/run/secrets/anthropic.com"` and `jwt_svid_file_name = "token"`, the daemon finds its token at `/var/run/secrets/anthropic.com/token`. The `jwt_audience` is `https://api.anthropic.com`.